**Following Claude's work in the VS Code new look**

Claude Code 2.1.334, released on December 1, 2026, improved several status displays in the "new look" of Claude Code in VS Code. The changes below were reported for the new look only.

*The working line.* This line indicates that a turn is under way. The release made it show the elapsed time and state the cause of a wait: Claude thinking, Claude Code starting, a slow Stop hook running, or a server that was overloaded or silent.

*Agents.* Each agent row began to name both the agent and its task. The agent map, an overview of the agents, showed the latest step of every agent still working and folded that agent's earlier steps. Once an agent finished, its card displayed the report it had produced.

*Background work.* Rows for work running in the background named the command. A Show output link opened the live output together with Stop, and monitor events displayed the line that had been caught.

*Failures and permissions.* Failed slash commands, edits, reads and MCP calls began to say plainly what went wrong, as did blocked tool calls and crashes. A step that never ran was described as not having run. Many permission cards for commands, though not all of them, started to explain why a command couldn't be checked or needed care.

Each display answered a different question. The working line covered the current wait, the agent map covered delegated tasks, Show output covered background commands, and the failure messages covered steps that ended badly or never started.